**The Claude Console's part in MCP tunnels**

The Claude Console handles four jobs in an MCP tunnels deployment on Claude Platform (research preview): creating the tunnel, registering your CA (certificate authority) certificate, retrieving the tunnel token, and attaching upstream MCP servers to an agent. Upstream servers are the private MCP servers that the tunnel routes traffic to. The Console does not run the tunnel stack, which is the software you operate inside your own network and deploy with Helm or Docker Compose.